An environment can be either archived or deleted with Anthropic's TypeScript SDK, and both actions are in the beta namespace. Archiving posts to the environment's `/archive` path and hands back the `BetaEnvironment` itself, which is what `client.beta.environments.archive` does. Deleting uses the DELETE verb on the environment's path and yields a `BetaEnvironmentDeleteResponse`, through `client.beta.environments.delete`.

```ts
// POST /v1/environments/{environment_id}/archive
client.beta.environments.archive(environmentID, { ...params })

// DELETE /v1/environments/{environment_id}
client.beta.environments.delete(environmentID, { ...params })
```